Before a trade study ranking is presented as final, Step 4 always calls for `reference/sensitivity-analysis.md`. Guidance on constraint compliance, the memo and the comparison table (Steps 5 to 7) sits in `reference/decision-memo.md`. Matrix validation, score citation, normalization and criterion direction, which occupy Steps 1 to 3, are handled by `reference/matrix-and-scoring.md`. Reading scores out of a manifest, whether generated or hand-authored, happens at Step 2 with the shared file `../../shared/contracts/variant-manifest.md`. This loading schedule belongs to `trade-study-report`, a skill in Anthropic's Claude for Manufacturing plugin.